**Preventing one bad tool input from crashing a stream loop (Python)**

An unguarded parse lets a single malformed tool input raise an exception out of a streaming loop. That can happen with Claude's fine-grained tool streaming, because the server passes fragments along without validating them. With the Anthropic Python SDK, a manual accumulator holds the joined text in `raw_input`, taken from the `tool_inputs` dictionary by block index, so the original is still on hand after a failure:

```python
raw_input = tool_inputs[event.index]
try:
    parsed = json.loads(raw_input)
except json.JSONDecodeError:
    print(f"Could not parse: {raw_input}")
else:
    print(f"Ready to use: {parsed}")
```

The exception to catch is `json.JSONDecodeError`.